"Mastering Async Agents: Production Insights from Cognition Labs" is an on-demand webinar from Cognition and Anthropic. Its page on claude.com describes it as a technical deep dive into async agents, meaning agents that work independently on complex tasks. The description says the session goes beyond theory to show three things: real implementations, architectural decisions, and practical learnings from building production async agent systems. The featured speakers are Jeremy Hadfield, of Applied AI at Anthropic, and Walden Yan, co-founder at Cognition.